**Q: How would I know if someone at Anthropic had read our retained Claude data? Do I just have to take their word for it?**

There is a way to check. Each time a human at Anthropic reads retained customer data, the read is logged to a tamper-proof entry. Customers who have Access Transparency can retrieve those entries and so verify human review for themselves.

Logging covers every human read, while retrieval of the entries is for customers with Access Transparency. Those reads are limited to begin with: a human reviewer can reach only content that Anthropic's automated safety system has flagged.